# Background work in a Claude Code mod: starting turns and stopping work

A mod extends Claude Code with JavaScript hooks. Every hook receives the mods API as its first argument, `$`, and most examples also take the event `e` and a `next` function that passes the event on. Work that outlives a single event runs on a timer created with `$.clock.every` or `$.clock.after`, started from a `session.start` hook.

A timer's callback doesn't start a turn by itself. When a background job discovers something that Claude should look at, it submits a prompt with `$.prompt.submit({ text })`. By default, Claude sees a sentence identifying the mod as the sender and then the text. Adding `asUser: true` drops that sentence, so the text arrives as the user's own words.

The timing of this call matters. `$.prompt.submit` holds until the session is idle, begins a new turn, and resolves at the moment that turn starts. A handler that runs while Claude is working should therefore call it without `await`.

Stopping follows two separate rules, depending on where the work lives:

| Where the work runs | What ends it |
| :- | :- |
| A timer from `$.clock.every` or `$.clock.after` | The timer stops after the mod's module reloads. Each timer also has a `cancel()` method. |
| Long-running work inside a hook | `next.signal`, an `AbortSignal`, aborts when the event the hook is handling is abandoned. |

A user interrupting Claude is one way an event gets abandoned. The signal only helps code that receives it, so a hook should hand `next.signal` to anything long-running that it starts.